The `cold-start-interview` skill in Anthropic's ai-governance-legal plugin (claude-for-legal repository) records the user's practice setting, such as in-house or solo, in two places within the practice profile, the configuration file that the interview writes. The first is the `**Practice setting:**` line under the `## Company profile` heading. The second is the structure of the `## Governance team and escalation` section, which is shaped by the same answer.